Mid-conversation system messages, which introduce system instructions partway through a conversation, are available on the Claude API and on Claude Models on Google Cloud (Anthropic managed) through both the Messages API and Managed Agents. The model list is the same for both: Claude Fable 5.2, Claude Fable 5.1, Claude Fable 5, Claude Mythos 5.2, Claude Mythos 5.1, Claude Mythos 5, Claude Opus 5.6, Claude Opus 5.5, Claude Opus 5, Claude Opus 4.8, Claude Sonnet 5.6, Claude Sonnet 5.5, and Claude Haiku 5.5.